Google Cloud credentials, rather than a Compliance Access Key or an Admin API key, read the Activity Feed for an organization on Claude Models on Google Cloud (Anthropic managed). The request address is the base URL without the workspace, followed by `/v1/compliance/activities`. Beforehand, the Compliance API must be on: someone holding `roles/claude.admin` enters the Claude Console from the Google Cloud console and switches on the **Compliance API** toggle.